Claude Code cost control covers two kinds of activity. Managing costs means tracking token usage and setting spend limits for a team. Reducing costs relies on four levers: context management, model selection, extended thinking settings, and preprocessing hooks. Claude Code charges by API token consumption, which is why token usage is the quantity to track and to bring down.